**How do I read a memory on Google Cloud (Anthropic managed)? I can't work out where the workspace goes.**

It goes in the URL, next to the project. For the beta Retrieve a Memory endpoint, the Google Cloud (Anthropic managed) request uses the host `claude.googleapis.com`, the `global` location, and an access token from gcloud:

```bash
curl https://claude.googleapis.com/v1/projects/$ANTHROPIC_GOOGLE_CLOUD_PROJECT/locations/global/workspaces/$ANTHROPIC_GOOGLE_CLOUD_WORKSPACE_ID/invoke/v1/memory_stores/$MEMORY_STORE_ID/memories/$MEMORY_ID \
    -H 'anthropic-version: 2026-10-21' \
    -H 'anthropic-beta: agent-memory-2026-07-22' \
    -H "Authorization: Bearer $(gcloud auth application-default print-access-token)"
```

After `/invoke` comes the ordinary endpoint path, with the `memstore_...` ID of the store and the `mem_...` ID of the memory. The `gcloud auth application-default print-access-token` command supplies the bearer token.